**Setting timeouts and turning off telemetry to Anthropic with variables**

An administrator can adjust Claude Code through environment variables in the JSON on the Enterprise Admin Console's **Claude Code** page. For a timeout or size limit, give a whole number to a variable like `BASH_MAX_TIMEOUT_MS`. For disabling a feature or telemetry sent to Anthropic, give `1` or `true` to a variable like `CLAUDE_CODE_DISABLE_BACKGROUND_TASKS` or `DISABLE_TELEMETRY`. Whether OpenTelemetry data carries the computer's name depends on `OTEL_RESOURCE_INCLUDE_HOST`, which works in both directions (`1`/`true` or `0`/`false`). All of these variables belong in the JSON's `env` block.